**Q: I've done plenty of Java upgrades, and I assume a careful code read catches the breakage. Did actually running both versions add anything in the code-modernization plugin's trials?**

It did. In the Claude Code plugin's Java 8 to 17 pilot on Eclipse Jetty's `jetty-util` module, building and running both versions found six changes that reading the code had not predicted. They included a direct buffer reported as memory-mapped on 17, a bundle plugin that wrote an invalid manifest while reporting SUCCESS, and a build on JDK 13 to 16 that would have shipped Java 8-labelled classes that crash on Java 8.

The same 946 tests gave the same results on both versions. Fifty tests were added for the 25 of 56 critical rules that had none, bringing the total to 996, with no differences.